Task budgets on the Claude API are a Messages API beta that gives Claude an advisory token allowance for a full agentic loop. The supported models on the Claude API are Claude Fable 5.2, Claude Mythos 5.2, Claude Fable 5.1, Claude Mythos 5.1, Claude Fable 5, Claude Mythos 5, Claude Mythos Preview, Claude Opus 5.6, Claude Opus 5.5, Claude Opus 5, Claude Opus 4.8, Claude Opus 4.7, Claude Sonnet 5.6, Claude Sonnet 5.5 and Claude Haiku 5.5.